Yesterday a garden-design app archived forty agent sessions, and this morning the storage graph is flat. The developer expected the space back within minutes.

In self-hosted Claude Managed Agents on Kubernetes, the dispatcher is the component that deletes each session's `/workspace` volume. Two conditions halt that work: the dispatcher can't reach the server, or the server refuses the dispatcher's environment key. While either lasts, no volumes are freed, so connectivity and the key are worth examining first.

The storage class is the other suspect. If its reclaim policy is `Retain`, the disk behind a volume stays, files included, after any deletion. Even uninstalling leaves it in place. In that case the dispatcher may have deleted the volumes while the underlying disks still count as used storage.